**Q: I expected the `--event` flag on `ant beta:sessions:events send` to be where my prompt goes as a plain sentence. Is that the right shape?**

No, the flag takes an event object. For a message to a Claude Managed Agents session, set `type` to `user.message` and make `content` a list of blocks. Your prompt goes inside a block of type `text`:

```bash
ant beta:sessions:events send \
  --session-id session_01JZCh78XvmxJjiXVy3oSi7K \
  --event '{type: user.message, content: [{type: text, text: "Summarize the benefits of type safety in one sentence."}]}'
```

The `content` value is a list even in this example, where it holds a single block. `--session-id` is the `id` returned when you created the session with `ant beta:sessions create`.